**Q: So with agents in operations, the idea is that they clear every break and the team steps away from that work, right?**

That isn't the outcome Anthropic describes. In "The AI Investment Firm", the stated result of using agents in middle-office operations is a split of the work. The operations team works through the breaks that need judgment, breaks being the items that fail to match in reconciliation. Agents take on routine work, and the guide gives inbox triage and statement checks as examples. The guide also says the operations team directs the agents' work.